Notes hygiene is the seventh and last item in the review list of the crm-autopilot skill's deal cleanup example, from Anthropic's Small Business plugin. The check looks for conflicting notes from the last 90 days. In the fictional Acme Q2 Expansion scenario the skill reports "No conflicting notes found in the last 90 days" and marks the item "No action."